**Where legal attestations for a library decision are recorded**

Legal attestations, "safe_for_phi" being one example, can accompany a decision on a skill or plugin submitted to the organization library. Anthropic's Compliance API keeps them on the `org_library_submission_resolved` record in `GET /v1/compliance/activities`. If a submission has two accepted records because publishing finished later, read the first, since the second always has an empty list. A decision made with no attestations has an empty list too. The optional array is named `attestations`.